A developer who spells out a Claude model's default effort in a request loses nothing from the prompt cache, because that is equivalent to leaving the value out. Picking a different value is riskier: cached messages can be invalidated, along with cached tools and system content on some models. Where the model supports per-message effort, placing the change in a `role: "system"` message inside `messages` preserves the cached prefix. The request field in question is `output_config.effort`.